**What Claude needs to follow a pull request from Slack**

To see whether a pull request has been reviewed, or to keep chasing it until a reviewer approves, Claude needs a link from the Slack channel to the code host, with GitHub as the example. A team can track a project without that link, since it is optional for project tracking overall, but code approvals cannot be chased without it. In Claude Tag this link is called the code connection.